To switch off auto mode in Claude Code, a settings file needs the string `"disable"` assigned to the right key, and that key has no value until someone sets one. There are two accepted places to write it. One is the top level of the settings file, and the other is inside the `permissions` object:

```json
{
  "permissions": {
    "disableAutoMode": "disable"
  }
}
```

The nested form is referred to as `permissions.disableAutoMode`, and the top-level form is simply `disableAutoMode`.